**Q: What goes into the meeting prep notes that Claude Tag writes? Is it just a copy of the calendar invite?**

The calendar event is only one of the inputs. Once you set up a meeting-prep routine (a request you send once and Claude repeats) in your direct message with Claude Tag, Claude posts a prep note there every morning for each meeting on that day's calendar. Each note is built from the event itself, your email and Slack threads with the attendees, and your documents.

You decide what the notes cover, so ask for whatever you want to know before a meeting. Check the thread or email a note cites before raising an open item, since a reply may have arrived after the note posted.